Twice in the life of a change, the merchant agent from anthropics/commerce-agents checks its guardrails. In that repository a merchant write is first staged, meaning it waits for a person's approval, and the check runs at that point; it then runs a second time at apply. The code for this is `check_guardrails`, and it shares a module with the in-memory `ChangeLedger`. That module is `changes.py` in the `merchant_agent` package.